**Reading the submitted prompt in a hook (Python Agent SDK)**

A hook callback that needs the text of a submitted prompt handles the `UserPromptSubmit` event of the Python Agent SDK and reads the string under `prompt`. Apart from `hook_event_name` and the base fields common to every hook input, such as `session_id` and `cwd`, that is the only field on the dictionary. Its type in `claude-agent-sdk` is `UserPromptSubmitHookInput`.

```python
def log_prompt(hook_input):
    print(hook_input["session_id"], hook_input["prompt"])
```